**Q: My foreground Claude Code sessions show working/waiting/done in the terminal, but a background session shows nothing, even after I updated and attached to it. How do I fix that?**

For a background session you have two ways to see status: look at its row in agent view, or attach to it so that your terminal shows the state through the OSC 7501 Program Status Protocol. Reporting while attached needs Claude Code v2.1.326 or later. Since you updated and still see nothing, the session itself may still be running the earlier version. Restart it from your shell, substituting the session's ID:

```bash
claude respawn <id>
```

Then attach again. Your terminal has to implement OSC 7501 for the status to appear there.